**Q: So I'm saving audio from Zoom RTMS to a file, and sometimes there's a pause between chunks. How do I keep playback continuous?**

A: Fill the gaps with silence, as the RTMS manual WebSocket example in the partner-built Zoom plugin (anthropics/knowledge-work-plugins) does. It tracks the last `msg.timestamp` for each stream. When the gap is 500 ms or more, it writes `Math.floor(gap / 20)` silent frames, each a `Buffer.alloc(640)` that represents 20 ms at 16kHz mono, before writing the base64-decoded audio.

```javascript
const now = msg.timestamp;
const last = lastTimestamps.get(streamId) || now;
const gap = now - last;

if (gap >= 500) {
  const silentFrames = Math.floor(gap / 20);
  for (let i = 0; i < silentFrames; i++) {
    const silentFrame = Buffer.alloc(640); // 20ms @ 16kHz mono
    writeToFile(silentFrame);
  }
}

lastTimestamps.set(streamId, now);

const audioBuffer = Buffer.from(msg.content, 'base64');
writeToFile(audioBuffer);
```